A replacement has nowhere to go if the old text is absent from the file. An application that edits files on Claude's behalf reports this by returning a `tool_result` with `"is_error": true` and a message along the lines of "Error: No match found for replacement. Please check your text and try again." That reply, sent in a `user` message, covers the zero-match case of `str_replace`, one of the commands in the Claude API's text editor tool, `str_replace_based_edit_tool`.